Some users already have a service connected to Claude, as in "I have Notion MCP connected", and what they lack is expertise in using it well. A skill built for them supplies that expertise by teaching Claude the best practices and optimal workflows for the connected service. Anthropic's "The Complete Guide to Building Skills for Claude" names this design tool-first, in contrast with problem-first skills that begin from an outcome the user describes.